Claude reaches for a Skill automatically under two conditions: the Skill is available in the environment, and it is relevant to the request at hand. That rule applies equally to an Excel Skill supplied by Anthropic and to a Skill a company wrote to hold its own knowledge. Both categories of Agent Skills, pre-built and custom, share this one mechanism.